About three seconds per run is the time a corporate launcher has to hand control to Claude Code with `exec`. Delays add up, since one background session may invoke the script three times, one after another, before producing any output. If your setup includes something slow like a single sign-on exchange, defer it or serve it from a cache, and put a separate time limit on each step that waits on the network. The three-second rule is part of the contract for `CLAUDE_CODE_PROCESS_WRAPPER`, which requires Claude Code v2.1.208 or later and is ignored on Windows.